**Q: I've been reading through the Canopy data model, and I assumed a Sub-task points to its parent through `epicId`, the same as a Story. Did I get that right?**

No, Sub-tasks use a different field. The Canopy build plan, found in Anthropic's archived `riv2025-long-horizon-coding-agent-demo` repository, models issue hierarchy with two optional fields. `epicId` names the parent epic for Stories, Tasks and Bugs. `parentId` names the parent issue for Sub-tasks.

Placement and ordering have their own fields. The optional `sprintId` says which sprint an issue is in, and `sortOrder` is a number for manual ordering within board columns or the backlog. Time tracking uses two optional numbers, both in minutes: `timeEstimate`, and `timeSpent` for logged work.